A conference company built a scheduling helper for a three-day event, and the event is over. The developer is writing the teardown job in Go and wants a step that retires the helper, beyond removing its ID from a config file.

In Claude Managed Agents (beta), that helper is an agent: a persistent object with a model, system prompt and tools, created once and referenced by ID. Removing the ID locally sends nothing to the platform. The operation that fits is archiving, done in the Go SDK with `client.Beta.Agents.Archive`:

```go
_, err = client.Beta.Agents.Archive(ctx, agent.ID, anthropic.BetaAgentArchiveParams{})
if err != nil {
    panic(err)
}
```

The method takes three arguments: the context, the agent's ID and a `BetaAgentArchiveParams` value, which is empty here. It returns a value and an error. The teardown job discards the first with `_` and checks the second.